**Configure page: adding Claude Tag connectors from a channel**

A channel's Configure page in Claude Tag shows the connectors for that channel, and it's also a place to add one. A connector gives Claude its own credential for a tool. The option to add appears only for people who can manage Claude's setup for that channel or for the whole organization. Channel managers qualify for the channels assigned to them. Every other channel member can see the channel's connectors on the Configure page but can't add one.